**A refusal with no token field at all**

Code that looks for a credit token in a Claude refusal may find that the field isn't there, not even as `null`. That absence points back to the original request, which went out without opting in to the beta. The opt-in has to happen up front, on the request that may be refused. The feature is fallback credit, currently in beta, and the value to add to that first request is `fallback-credit-2026-07-01`. The refusal already received is retried without a token.